**A plugin command that older Claude Code builds accepted**

Older builds of Claude Code inserted a plugin option's configured value straight into the shell command that referenced it. A shell-form hook such as `./scripts/notify.sh ${user_config.webhook_url}` had its value substituted, and the same was true for monitor commands and MCP `headersHelper` commands. Current builds refuse to start these components and report that they reference `${user_config.*}`. The dividing line is v2.1.207: substitution into the shell command was the behavior before that version.